**Q: Tavily connector for Claude: which tools?**

It provides five tools, according to its Claude marketplace listing:

```
tavily_search
tavily_extract
tavily_crawl
tavily_map
tavily_research
```

All five names begin with the `tavily_` prefix. Three of them, `tavily_search`, `tavily_extract` and `tavily_research`, line up with the listing's description of Tavily as one API for search, extraction, and research, while `tavily_crawl` and `tavily_map` round out the set. Together they are what the Tavily connector exposes to give Claude real-time web access. The listing names the tools but does not describe their parameters.